**`id`, `title` and `status` in `patches.json`**

`id`, `title` and `status` are the three fields present on every unit (the entry for one selected finding) in `patches.json`, the fix job's working record in the Claude Security plugin for Claude Code. The `id` is the finding id and must match this pattern:

```
^F[0-9]{1,9}$
```

It is the only value derived from the report that is acted on. The `title` quotes the finding's title. The `status` takes one of three values: `patch_written`, `declined` or `skipped_stale`.